An appliance repair owner opens a message from a customer whose unit is still acting up after a visit. She wants the customer to hear back quickly, but she has not decided whether to offer anything or whose fault it was.

For an unhappy customer, the inbox-manager skill in Anthropic's Small Business plugin tells Claude not to draft the fix and not to draft an offer. Claude drafts the acknowledgement and gets it to the owner fast, because compensation and blame are owner decisions. The reply-drafting reference shows the pattern:

```
Hi Marisol,
Sorry — that shouldn't still be cycling after we were out. I'm looking at it
now and I'll call you today.
Thanks, Ray
```

Claude then flags the email in "needs you" so that the owner actually makes the promised call.